**Q: I keep pasting whole files into Claude Code for review, and it's getting old. Could I make a slash command where I only give it a path and the file gets pulled in?**

Put `@` in front of the path, which includes that file's contents in the command. It also works in front of an argument placeholder such as `$1`, the first argument typed after the command name. The command-development skill in Anthropic's plugin-dev plugin uses this example:

```markdown
---
description: Review specific file
argument-hint: [file-path]
---

Review @$1 for:

- Code quality
- Best practices
- Potential bugs
```

Invoking `/review-file src/api/users.ts` makes Claude read `src/api/users.ts` before it processes the command.